Seconds before dialing, a solar installer wants to glance at one place and see who the prospect is, how big the deal is and what to ask for. The `call-list` skill in Anthropic's Small Business plugin produces a call card for each selected lead with that information:

```
{Rank}. {Contact Name} — {Company}
Deal: {currency code} {amount} | Stage: {stage} | Last contact: {X days ago}
Signal: {most recent activity}

TALKING POINTS
• {point from email/deal context}
• {point from email/deal context}
• {open question to ask}

GOAL FOR THIS CALL: {one sentence — advance to next stage / re-engage / close}
```

The header gives rank, contact and company, followed by the deal's currency code, amount, stage and days since last contact. The signal is the most recent activity. Two talking points come from email or deal context, and the third is an open question. A one-sentence goal ends the card: advance to the next stage, re-engage or close.